**I'd assumed a Claude API feature either keeps nothing or keeps everything indefinitely. Is there a middle ground?**

Yes. A feature that doesn't need to store customer prompts or responses might be eligible for zero data retention (ZDR). The word is "might": needing no storage makes eligibility possible but doesn't promise it.

A feature that can't work without storage is designed for the smallest possible retention footprint. Anthropic retains only what is technically necessary for that feature to function and purges it on the shortest practical time to live (TTL), the period after which stored data is removed. Anthropic also aims to give customers control over how long the data is kept.